**Q: We have a monorepo with lots of teams. I assumed everyone using Claude Code is stuck loading every team's conventions. Is that so?**

A: No. Anthropic recommends giving each team's directory in a monorepo its own subdirectory CLAUDE.md, so teams load only their own conventions. A subdirectory CLAUDE.md loads when Claude reads a file within that directory, and not at session start.

Individual developers have a further control. Claude Code's `claudeMdExcludes` setting lets them skip CLAUDE.md files from teams whose code they never touch. Both suggestions appear in Anthropic's June 2026 article "Steering Claude Code: when to use CLAUDE.md, skills, hooks, and subagents."